Twelve runs into the month, a cinema chain's showtime-blurb agent is still working, although its developer expected everything to halt once a combined $20 had been spent.

The setting he used, a budget on a Managed Agents deployment (beta), is a per-run limit. A deployment starts sessions, and its cap is copied onto each one:

```json
{
  "budget": {
    "type": "limit",
    "max_list_cost": { "amount": "2000", "currency": "USD" }
  }
}
```

The amount is in cents, so every session gets its own $20 ceiling, measured at public list rates. Nothing in this object bounds the deployment's cumulative spend: twelve runs have twelve separate caps. The right figure is therefore what a single run may cost. Each session's tracked spend is reported in its `usage.list_cost`, and a session can finish a fraction past its cap because the request in flight still completes.